Scripting the first release of a crop-planning plugin for an agricultural cooperative, a developer asks whether one upload call is enough to put it in front of the agronomists.

It may not be. A plugin created with `POST /v1/organizations/plugins` in the Claude Enterprise Plugins API begins with no installation settings, the values that determine who can use an organization-owned plugin. It inherits the default of its marketplace (the container that holds it), and that default is `not_available`, meaning hidden, unless someone has set one.

Her script can add a second step with the same Enterprise Admin API key: `POST /v1/organizations/plugins/{plugin_id}/installation_settings/{target}`, for the whole organization or for one group. If she grants access through an Agronomists group, that access depends on the group's existence, because deleting a group removes its settings from every plugin.